Effort defaults vary across Claude models. Effort is the Claude API setting for how many tokens a model spends on thinking, text and tool calls, and a request that omits it runs at whatever level that particular model defaults to. Because the level is not uniform, requests should state effort explicitly. Code that does so keeps a known level regardless of which model it calls, provided the model accepts that level with the `thinking` setting being sent.